A retailer serves Claude through Amazon Bedrock under a model ID that doesn't reveal which Claude model it is. The cloud administrator set a ceiling and a starting level for thinking, but on the older desktop builds across the stores, neither seems to do anything.

This is known behavior in Claude Desktop on third-party (3P). On Amazon Bedrock and Google Cloud's Agent Platform, before Claude Desktop 20.24353.0, the app might not send an effort level for an unrecognized model ID that has no `behavesAs`. In that case neither `maxEffort` (the per-model cap) nor `defaultModelEffort` (the default model's starting level) has any effect.

To make both apply, set `behavesAs` on the model's `inferenceModels` entry to the ID of the Claude model behind it, for example `"behavesAs": "claude-sonnet-5"` when the ID serves Claude Sonnet 5. That field needs Claude Desktop 4.29.0 or later.